Marcus leads a small platform team with a mixed week ahead. A contractor has to learn a service nobody documented, an outage needs explaining, and a large rename is planned for a shared library. He wants to know whether one Claude Code add-on could help with all three.

According to its marketplace listing, the Sourcegraph plugin for Claude Code supports five kinds of work. Users can explore unfamiliar codebases, trace how symbols are used across repositories, investigate incidents through commit history, audit code for security patterns, and assess the impact of refactors before making changes.

Those uses match Marcus's list: exploration for the contractor, commit history for the outage, and symbol tracing with impact assessment ahead of the rename. The listing ties them to the plugin's twelve integrated tools for search, code navigation and analysis, which work against the team's Sourcegraph instance via MCP.